**Q: Our finance team has a reporting script that needs our Claude for Government usage data. Does someone have to log in every time it runs?**

No. Give the script an admin API key. In Claude for Government, an admin API key lets a script read your organization's audit events, usage reports, or both, without anyone signing in. It is meant for security, finance, and reporting tools like yours.

Two limits apply. The key is read-only, so the script can pull data but can't change anything. And a key created in the organization admin portal reads only that one organization. Owners and Primary Owners are the people who typically create these keys for the tools that need them.